**Three clues that identify the platform**

AWS runs the service, the agent's built-in tools execute either on your own machine or in your own AWS account, and the setup steps come from AWS's documentation. One way of using Claude Managed Agents (beta) matches all three descriptions. It isn't Claude Platform on AWS, despite the name, since Anthropic operates the service there. The platform that fits is Amazon Bedrock.